Before reorganizing departments, a ski resort operator wants to know which teams have their own access rule on a company scheduling plugin. A developer is asked for a quick Python printout.

`GET /v1/organizations/plugins/{plugin_id}/installation_settings` in the Plugins API lists an organization-owned plugin's installation settings, ordered by `created_at` descending. It needs an Enterprise Admin API key with the `read:plugins` scope. In the Python SDK, iteration fetches further pages automatically:

```python
client = anthropic.Anthropic()

settings = client.organization.plugins.installation_settings.list(
    "plugin_01Hq3vX8kZcN2mB7pR4tY9wL"
)
for setting in settings:
    print(f"{setting.plugin_id}: {setting.installation_preference}")
```

The list holds each group's setting and the plugin's own organization-wide setting. That organization-wide entry is absent while the plugin inherits its marketplace's default. The `target_type` filter accepts `organization` or `rbac_group`, and `rbac_group` narrows the result to team rules.

The API is open to Claude Enterprise organizations only, not Claude Console organizations or those with HIPAA readiness enabled.